The activity panel of a genealogy app is unreliable. For some record-matching workers it starts out empty and misses the opening message; for others a line appears twice.

The workers are threads of a workflow run in Claude Managed Agents (beta). A thread's stream does not replay earlier events. Its event list can also be empty just after `session.thread_created`, because the server writes the first event afterward. Order solves it: open the stream, then list, then skip any streamed event whose `id` the list already returned. In Python:

```python
with client.beta.sessions.threads.events.stream(
    thread.id,
    session_id=session.id,
) as stream:
    seen = set()
    for event in client.beta.sessions.threads.events.list(
        thread.id,
        session_id=session.id,
    ):
        seen.add(event.id)
        print(event.type)
    for event in stream:
        if event.id in seen:
            continue
        print(event.type)
```